A large volume of uncached input in a Claude API usage report does not by itself promise large caching savings. Consider a classifier that sends a short instruction plus a different support ticket each time: the tickets never repeat, so they can never be cached. An application whose shared prefix already hits the cache has equally little left to gain. Reading the request-building code alongside the `uncached_input_tokens` measurement separates cacheable input from unique payload and yields a realistic prompt-caching ceiling.